**Worked example: from a click to a prompt in a code map playground**

This example follows one comment through a playground built from the code map template of the playground skill, part of the Playground plugin in Anthropic's claude-plugins-official repository. In such a playground the architecture appears on an SVG canvas, layer and connection filters narrow the view, and comments on components feed the generated prompt. The template calls click-to-comment the key differentiator of code maps.

The user clicks the node labeled API Client. A modal opens showing the component name, its file path `src/api/client.ts` and a textarea. The user types "I want to add retry logic with exponential backoff here." and saves. The comment joins the list, and the node gains a colored border. It is stored together with its component context:

```javascript
state.comments.push({
  id: Date.now(),
  target: node.id,
  targetLabel: node.label,
  targetFile: node.subtitle,
  text: userInput
});
```

Here `targetLabel` holds "API Client" and `targetFile` holds the file path, since a node's subtitle is its path. The sidebar now lists the component name, a preview of the comment and a delete button.

The prompt combines system context with the feedback:

```
This is the [PROJECT NAME] architecture, focusing on the [visible layers].

Feedback on specific components:

**API Client** (src/api/client.ts):
I want to add retry logic with exponential backoff here.
```

Only comments the user added appear there, and the visible layers are mentioned when the full system is not on display. If the user deletes the comment, it leaves the list, the node's look is updated and the prompt is regenerated.